Before draft seat assignments are published to a building's live floor plan in Robin, Claude always shows the changes that the draft would make. A confirmation step likewise comes ahead of any booking, change or cancellation. Both behaviors are claims made by the Claude marketplace listing for Robin (Workplace), and they describe how Claude acts within that integration with the Robin workplace platform.